# Questions and Answers About Claude Cowork

**What is Claude Cowork?**
It is Anthropic's knowledge work agent. In an article dated June 5, 2026, Anthropic introduced it as "our new knowledge work agent" and said that it lets people delegate work to Claude.

**Why would someone delegate work to it?**
Anthropic's stated reason is focus. With the delegated work in Claude's hands, the user can spend attention on more strategic and creative problems.

**What does the user have to provide?**
The user describes three things: the goal, the desired outcome and the cadence, which is how often the work should happen.

**Does the user lose sight of the task after handing it over?**
Anthropic says no. Claude lays out the steps and does the work, and in Anthropic's words it does so while "ensuring that you're along every step of the way."

**How does Claude Cowork relate to chat and Claude Code?**
Anthropic's product matrix, a comparison for deciding when to use which tool, gives each one its own role. Chat is for conversational drafting, Claude Code is for coding, and cross-app knowledge work goes to Claude Cowork.

**Where does that matrix appear?**
It is part of "The Claude Cowork product guide," which Anthropic published on June 5, 2026. The guide is a practical introduction for people getting started with Claude Cowork, and it deals with the workflows, habits and plugins that turn ideas into polished deliverables.